An engineer at a robotics company has sketched a new training method over the weekend. Before he pitches it to his team, he wants to know whether someone has already published the same idea.

This is a prior-work check, and it is one of three jobs that Lacuna is meant for. Lacuna, available to Claude through the Lacuna Research connector on the Claude marketplace, is described in its listing as "a knowledge graph of machine learning and AI research". A knowledge graph stores items together with the links among them. The other two stated purposes are literature review and related work, so if the idea turns out to be new and he writes it up, Lacuna is also intended to help with the related-work part of his paper. He would add the connector to Claude and describe his method in a search request.